**Worked example: approving forty candidate messages at once**

Ray owns a small service company and has finished screening applicants with the hiring-screener skill in Anthropic's Small Business plugin. Forty messages are drafted. The skill tells Claude to show every message and every calendar invite before it sends, with no exceptions and no batching past the owner's eyes, and to present them grouped with counts:

```
Ready to send, pending your yes:
  3 interview invites — Marcus R., Dana W., Priya S. (times below)
  2 holds — through Aug 8 — Luis T., Ana G.
  31 declines — Alvarez, Brennan, Cho, Deng, Ferro, … (full list below)
  4 question emails — the "cannot assess" group — Kim, Osei, Vance, Whitlock

Want to read any of them before I send?
```

**The counts** turn forty approvals into a single decision.

**The names** let Ray audit that decision. Every recipient is named, declines included, because a bare count of 31 is unauditable. If someone Ray meant to interview sits among the declines, this list is where he can spot it. A misdirected rejection cannot be recalled.

**The date** on the holds line is a commitment. A hold goes to a strong candidate who is not first in line, and tells them they remain under consideration, roughly where things stand, and the specific date by which they will hear. That date is the message's whole value, so Aug 8 goes on the calendar as part of sending, and the follow-up happens then. The skill rates a broken promise here as worse than no message.

**If Ray has no mail connector,** the same grouped list becomes the deliverable, with every message written out in full and labelled with its recipient for Ray to paste and send. The skill says nothing about that result is degraded, because the writing and the sorting were the work.